**Worked example: a first Python call to Claude in Microsoft Foundry with an API key**

Suppose you have a Foundry resource named `example-resource` and, within it, a deployment of Claude Opus 5.6 that kept its default name, `claude-opus-5-6`. A deployment is the model instance you call through the API.

Start by fetching the key. In the new Foundry portal, select **Build**, then **Models**, open the deployment, and go to **Details**. Copy the **Key** value and note the **Target URI**, the endpoint URL. Store the key in the `ANTHROPIC_FOUNDRY_API_KEY` environment variable.

The Anthropic Python SDK provides the `AnthropicFoundry` client:

```python
import os
from anthropic import AnthropicFoundry

client = AnthropicFoundry(
    api_key=os.environ.get("ANTHROPIC_FOUNDRY_API_KEY"),
    resource="example-resource",  # your resource name
)

message = client.messages.create(
    model="claude-opus-5-6",
    max_tokens=1024,
    messages=[{"role": "user", "content": "Hello!"}],
)
print(message.content)
```

For API key authentication, the client needs the key plus either a resource name or a base URL. Here it receives `resource`, and the SDK expands that into `https://example-resource.services.ai.azure.com/anthropic/`. Passing `base_url` with the full URL is the alternative, but the two parameters are mutually exclusive.

The client also reads its settings from the environment when the variables are defined: `ANTHROPIC_FOUNDRY_API_KEY`, `ANTHROPIC_FOUNDRY_RESOURCE` and `ANTHROPIC_FOUNDRY_BASE_URL`. The last one can stand in for the resource name in every Anthropic SDK except C#.

Note what `model` means here: it is the deployment name. Had you named the deployment `my-claude-deployment`, you would write `model="my-claude-deployment"`.